**When a client may not reject a tool's name**

A developer adding validation to a Model Context Protocol (MCP) client, such as the Ruby client from the "Build an MCP client" tutorial, may want to check the names of the tools that a server lists. The check should accept every name that is well formed by the protocol's rules, so a conforming name ought to pass. The standard to validate against is the tool name format that MCP itself specifies.